A freelance social media manager has clients spread over many platforms: a dentist who cares about local search, a newsletter writer, and a fashion label that relies on short video. Before connecting a scheduling tool to Claude, she needs to confirm that all their networks are covered.

Buffer's listing in the Claude Marketplace says it works with "all major social media networks" and names twelve: Instagram, Facebook, LinkedIn, X, TikTok, YouTube, Pinterest, Threads, Bluesky, Mastodon, Google Business Profile and Substack. She can check each client against that list. Google Business Profile is there for the dentist, Substack for the newsletter writer, and TikTok, Instagram and YouTube for the fashion label. Once Buffer is connected, Claude can work across every channel in her Buffer account.